**Q: Solo practitioner, nobody above me. Will ip-legal's setup still ask who approves my cease-and-desist letters?**

No. For a solo or small firm without a hierarchy, the `cold-start-interview` skill in the ip-legal plugin (Anthropic's claude-for-legal repository) instructs Claude to skip or reframe the internal approval chain. In place of "who signs off on a C&D," the question becomes "when do you call in outside counsel or a colleague for a second opinion." Approvals in your practice profile then map to "consult," not "route for approval." The approval table that the interview writes for you lists consult triggers, meaning the situations in which you bring someone else in, and it does not list internal approval levels.